`error_code` is not a closed enumeration in the Plugins API for Claude Enterprise organizations. It appears under `error.details` when one status has several causes that call for different handling, and new codes might be added. A client that meets a code it does not recognize should treat the response the way it treats that HTTP status, such as 400, 403, 409 or 503.